**Changing effort without making it stick**

Claude Code 2.1.257 narrowed some effort changes to a single session. A new model's default-effort hold, which used to be lifted permanently by `--effort`, is now lifted by that flag only for the session it starts. While the hold lasts, an effort chosen on claude.ai for a Remote Control session takes effect. For a change confined to the current session from inside the effort menu, the user presses `s` in `/effort`, as in `/model`.